"The Future of AI at Work: Introducing Cowork" is a webinar that Anthropic makes available on demand. Two Anthropic speakers present it: Boris Cherny, who is Head of Claude Code at Anthropic, and Mikaela Grace, who is listed under Applied AI at Anthropic. Its subject is Cowork, the product named in the title, and it is hosted among the webinar resources on claude.com.